**Q: I assumed the "production" example in the riv2025-long-horizon-coding-agent-demo infrastructure README is the one that turns on Spot instances. Is it?**

No, Spot appears in the cost-optimized example instead. The infrastructure README of the archived anthropics/riv2025-long-horizon-coding-agent-demo repository describes Fargate Spot instances, enabled with `useFargateSpot=true`, as 60% cheaper. Its cost-optimized deployment combines Spot with less CPU, less memory and three days of log retention:

```bash
cdk deploy \
  -c useFargateSpot=true \
  -c cpu=1024 \
  -c memory=4096 \
  -c logRetentionDays=3
```

The production example leaves `useFargateSpot` at its default of `false` and asks for more resources:

```bash
cdk deploy \
  -c projectName=claude-code \
  -c environment=prod \
  -c cpu=4096 \
  -c memory=16384
```

Since 1024 CPU units equal 1 vCPU, that is 4 vCPU against the cost-optimized 1 vCPU.